**How to Give an Embedded Zoom Page Camera and Microphone Access**

These steps follow the Web SDK Embedding guide in the Zoom plugin, a partner-built Claude plugin in Anthropic's knowledge-work-plugins repository. They apply to a Zoom Meeting SDK or Video SDK page placed in an iframe.

1. Start from the guide's minimal iframe configuration. Its `allow` attribute lists `camera; microphone; display-capture`, and its `sandbox` attribute lists `allow-scripts allow-same-origin allow-forms`.

```html
<iframe
  src="https://your-zoom-app.com/meeting"
  allow="camera; microphone; display-capture"
  sandbox="allow-scripts allow-same-origin allow-forms"
></iframe>
```

2. Look up the current permission state with `navigator.permissions.query`, once for the camera and once for the microphone. Each result has a `state` of 'granted', 'denied' or 'prompt'.

```javascript
async function checkPermissions() {
  const camera = await navigator.permissions.query({ name: 'camera' });
  const microphone = await navigator.permissions.query({ name: 'microphone' });

  return {
    camera: camera.state,
    microphone: microphone.state
  };
}
```

3. Request both permissions before joining the meeting. The guide calls `navigator.mediaDevices.getUserMedia` with video and audio set to true, inside a try/catch. The function returns true on success. When permission is denied, it logs the error and returns false.

```javascript
async function requestMediaPermissions() {
  try {
    await navigator.mediaDevices.getUserMedia({
      video: true,
      audio: true
    });
    return true;
  } catch (err) {
    console.error('Permission denied:', err);
    return false;
  }
}
```

4. If the camera or microphone is blocked, go back to the iframe, because the guide's troubleshooting table says to check the `allow` attribute. The same table covers two other problems. A SharedArrayBuffer error calls for adding the COOP/COEP headers (Cross-Origin-Opener-Policy and Cross-Origin-Embedder-Policy), and cross-origin errors call for configuring CORS properly.